The native mobile SDK scenario for Zoom Contact Center, part of the partner-built Zoom plugin in Anthropic's knowledge-work-plugins repository, closes with two steps that come after the chat or video UI has been launched. Step four is to handle disconnect/rejoin links for video. Step five is to end the flow and release the service resources. The scenario's stated goal includes letting a customer mobile app recover from interruptions.